**Our automation pauses before it calls `POST /v1/organizations/telemetry_destinations/{id}/test`. Is that call covered by the update action, or does it have its own?**

It has its own. Claude Platform on AWS controls access with AWS IAM, and the test route needs `aws-external-anthropic:TestAccountTelemetryDestination`. Telemetry destinations, which export telemetry from your workspaces, are managed under `/v1/organizations/telemetry_destinations`. The destination-level routes below that base path map to actions like this:

```text
POST   (collection)      CreateAccountTelemetryDestination
GET    (collection)      ListAccountTelemetryDestinations
GET    /{id}             GetAccountTelemetryDestination
POST   /{id}             UpdateAccountTelemetryDestination
DELETE /{id}             DeleteAccountTelemetryDestination
POST   /{id}/test        TestAccountTelemetryDestination
GET    /{id}/workspaces  ListAccountTelemetryDestinationWorkspaces
```

Each name takes the `aws-external-anthropic` service prefix in a policy. All seven are account-scoped, so grant them with `Resource: "*"`. Adding or removing a single workspace on a destination is authorized by two further actions, `AddTelemetryDestinationWorkspace` and `RemoveTelemetryDestinationWorkspace`.